Past session transcripts can be used to tidy up what an agent remembers. In Claude Managed Agents, one feature reads those transcripts alongside an existing memory store and writes a reorganized output store that merges duplicate entries, replaces stale ones, and surfaces new insights. Trying it required an access request and the `dreaming-2026-04-21` beta header when it opened as a research preview on May 6, 2026. The feature is called Dreams.